Three questions tend to follow once Claude is returning JSON that matches a supplied schema, the stable capability known as structured outputs. Which parts of JSON Schema can appear in the schema without provoking a 400 error? How is the order of properties such as `name` and `email` handled? How is the schema compiled? Feature support, property ordering and compilation are all addressed in one body of rules, which also sets limits on schema complexity. On Claude Platform that body is named the structured outputs schema rules, and it is relevant when calling supported models like `claude-opus-5-6` through the Claude API.